Reviewing a pull request thoroughly means looking at several separate things: whether comments are right, whether tests cover the change, how errors are handled, how types are designed, the general quality of the code, and whether it could be simpler. One plugin in Anthropic's `claude-plugins-official` repository on GitHub assigns these six concerns to 6 specialized review agents, which work either individually for a narrow review or jointly for a full one. That plugin is the PR Review Toolkit, listed as `pr-review-toolkit`.